Step 4 of the month-end-prep skill, the duplicate check in Anthropic's Small Business plugin, scans bills and invoices when the ledger is Xero, not bank lines. The reason lies in how Xero records a double entry. A bill keyed in twice becomes two `AUTHORISED` documents, meaning approved and unpaid, and no bank line appears until one of them is paid. A scan of the bank side cannot see that pair.